**The Claude Code Chrome extension**

The Claude Code Chrome extension lets Claude use a browser during frontend work, so it can iterate until a site looks good. It is available for both Chrome and Edge, and the download is at code.claude.com/docs/en/chrome. Anthropic's Claude Code team uses the extension every time they work on web code, as a way for Claude to verify its own output.